**Q: My understanding is that Moody's Credit MCP includes ownership structures and annual reports, not just ratings. Is that correct?**

That is correct, and both appear among the eight data categories on the Claude marketplace listing for Moody's Credit MCP. The categories are:

- Global entity firmographics and identifiers
- Entity hierarchies and ownership structures
- Detailed global entity financials
- Moody's Ratings credit ratings and research
- Expected default frequency
- Economic data and research
- News and media
- Annual reports

Credit ratings and research from Moody's Ratings make up a single item on that list. The rest describe entities, their default risk, the economy and the news.